**When notes and reasoning cannot be separated**

An app that wants to show Claude's between-tool notes while hiding its reasoning has no marker to filter on if update text and reasoning text look alike. That is the situation with thinking `display: "summarized"` on supported models like Claude Fable 5.2, where progress updates (Claude API beta) do include their text but are indistinguishable from reasoning. A block holding no more than a single thinking title is what an update gets under `display: "titles"`.